**Q: How long might I wait on a Claude Message Batch? I figured a few seconds, so my Rust program throws away what `create` returns.**

A Message Batch can take up to 24 hours, so keep the return value and store its id. In the Anthropic Rust SDK:

```rust
let batches = client.messages().batches();
let mut batch = batches.create(requests).await?;
println!("Created {}", batch.id); // store it
```

`batch.id` is the argument for both later calls. `batches.retrieve(&batch.id).await?` checks the status, and `batches.results(&batch.id).await?` fetches the outputs once the batch has ended. Since the wait may outlast the process that submitted the batch, save the id somewhere more durable than a local variable right after `create` succeeds.